**Extra parameters are refused, not skipped**

A nonprofit's volunteer developer wraps the Claude Compliance API in a proxy that forwards whatever query string the browser sends, including the front end's own tracking parameters. She assumes the server will skip anything it does not know, but requests come back with status 400.

The Compliance API rejects any query parameter that the endpoint does not define. The response is an `invalid_request_error` whose message names the offending parameter. When the name is a near miss, such as brackets in place of a dot or a missing `[]` suffix, the message also suggests the defined name:

```text
Unknown query parameter: 'created_at[gte]'. Did you mean 'created_at.gte'?
```

Her proxy should forward only the parameters listed for that endpoint in the Compliance API reference, spelled exactly as shown there, and drop everything else before sending.